**How to go from a public page to registration code with WebMCP Evaluator**

These steps follow a developer who wants to make one page of a site ready for AI agents, using the WebMCP Evaluator plugin from the Claude marketplace.

1. **Pick a single page.** WebMCP Evaluator reviews one public HTTPS page, so the developer chooses a page that meets both conditions.

2. **Get the review.** The plugin produces a detailed, actionable review and build plan. According to its listing, the plan rests on the content of that particular page and not on generalized advice.

3. **Read the recommendations against the page.** The part of the plan headed "Recommended tools" lists tools to add. Every entry is tied to a link, a form, or a tool that the page has already registered, so the developer can find the element behind each suggestion. If the chosen page has a search form, for example, that form is the kind of element to which a recommendation can be tied.

4. **Ask Claude for the code.** The listing says that users can ask Claude to turn the recommended tools into WebMCP registration code.

5. **Ask Claude for a summary if someone else owns the site.** The other follow-up that the listing suggests is having Claude summarize the plan for the site owner.

The listing characterizes what the developer receives as "the build list beyond a free scan score."